**Our teammate's prototype requests `org:billing_attribution`. Should I copy that scope into the new integration?**

*I'm rebuilding our Claude Platform OAuth flow, and his version seems to have worked.*

Use `billing:attribution` instead. The `org:billing_attribution` scope is deprecated, and `billing:attribution` takes its place. Requesting it asks for a connection through which your app can bill a customer's Claude organization for the Claude API requests that the customer directs you to make.

In the authorization request, the `scope` parameter can carry it in two forms:

```text
billing:attribution
billing:attribution offline_access
```

The second form also asks for a refresh token. Before you plan a launch around this, note that Claude Platform OAuth is a Beta Service: its endpoints, parameters and behavior can change, and it might not be suitable for production use.